**Writing `ONCALL.md` at the end of the Interview**

`ONCALL.md` is the on-call policy file that Claude completes at the end of Phase 2 (Interview) of the `oncall-setup` skill in Anthropic's oncall-kit. Claude builds it from `templates/ONCALL.md`, replacing every `{{...}}` with the team's answers. Fields that no question block covered get a sensible default, marked `(proposed)` and listed explicitly at the gate. Blanks are never left, and a default is never presented as the user's decision. The gate is passed when the human signs off the posted `ONCALL.md` diff.